**My job timed out while denying a spend limit increase request. Is it safe to retry, and what if another admin approved it in the meantime?**

Retrying is safe. In the Spend Limits API for Claude Enterprise, `POST /v1/organizations/spend_limit_increase_requests/{id}/deny` is idempotent on `denied`. If your first attempt went through, the repeat call returns 200 with the existing resource.

An approved request behaves differently: the endpoint rejects an attempt to deny it. That difference lets automation separate a harmless retry from a conflicting decision, such as the other admin's approval in your scenario. Both `approved` and `denied` are terminal statuses, so the rejected deny leaves the approval standing. The call requires an Enterprise Admin API key with the `write:spend_limits` scope.